A finance graduate on a summer placement has a background write-up of a retailer, with two short executive profiles and a handful of risks. He asks whether it is deep enough to feed the final report.

The initiating-coverage skill in Anthropic's anthropics/financial-services repository sets measurable thresholds. Before Task 5 (Report Assembly) starts, it verifies the company research from Task 1 against four items. The document must exist and run to 6-8K words. Management bios must be complete, at 300-400 words each for 3-4 executives. The competitive analysis must cover 5-10 competitors, and the risk assessment must cover 8-12 risks. Depth matters because Task 5 copies this content verbatim into the report's Company 101 sections. Two profiles fall short of the required 3-4, and a failed verification means stopping to complete the missing task first.